A student has restarted a workshop dashboard several times and worries that each restart left duplicate agents in the cloud. The class is ending, and he wants to tidy up without wiping his classmates' work on the shared API key.

In Anthropic's "Ship Your First Managed Agent" workshop, the app saves resource IDs in `.sre-state.json` and reuses them, so restarting it creates nothing new. For the tidying, the repository includes `cleanup.py`, which removes only the resources listed in his own state file. The README advises trying `--dry-run` first:

```bash
python cleanup.py --dry-run
python cleanup.py
```

Because the script works from his state file, resources that other people created under the same key are not among those it removes.